Kwame administers his company's Claude apps gateway and is tracing how developer machines connect to it. He knows the download of managed settings checks the gateway's identity, and wonders whether logging in does too. He is also collecting debug logs for a tool server that will not connect.

Claude Code 2.1.257 (September 1, 2026) touched both matters. It changed Claude apps gateway sign-in and token refresh requests to verify the gateway's pinned TLS certificate, as the managed settings fetch already did. From that version, all three kinds of request check the pinned certificate.

The release also improved logs for MCP (Model Context Protocol) servers. Credentials carried in a server's URL or request headers became redacted in MCP connection and OAuth debug/error logs. Kwame can run `claude --version` to confirm that a machine has 2.1.257 or later.